**I've only just become an admin for our Claude Enterprise account, and I'm still finding my way around. I assumed that connector permissions for a custom role were something members set in their own settings. Is that right, or is there a place where I do it?**

That assumption is mistaken, because this is an admin setting. On Claude Enterprise, admins set connector access for each custom role in Organization settings > Roles. A custom role there has a Connectors tab, and on that tab a connector's tools can be set to allowed or blocked. Anthropic's changelog illustrates the tab with the Asana connector, showing Asana tools marked allowed or blocked for one role.